**Is `subPath` fine for mounting Agent Proxy secrets in Kubernetes?**

*I normally mount single Secret keys with `subPath`. Can I do that for the self-hosted Agent Proxy's secret values?*

Avoid it, because a `subPath` mount doesn't update. Entries in the self-hosted Agent Proxy's secrets file name where each credential value is, and in Kubernetes both `file:` and `env:` values come from Secrets:

* A `file:` value comes from a Secret mounted read-only as a whole volume.
* An `env:` value comes from `secretKeyRef`.

Keeping the Secret itself current is your job. In Kubernetes, use your own sync in place of the root script for other secret managers. A mounted `file:` value then changes in the pod after a delay, which can pass a minute, while an `env:` value needs a proxy restart.